**Q: When Claude builds a Word tear sheet with the S&P Global plugin, does it write its own docx-js styling from the style guide's colors and fonts? I assumed the style description was what it coded from.**

No. The tear-sheet skill in the partner-built S&P Global plugin, in the GitHub repository anthropics/financial-services, instructs Claude to create document elements with five exact docx-js component functions and to copy them into the Node script it generates. The wording is: "You MUST use these exact functions to create document elements. Do NOT write custom docx-js styling code." The skill's Style Configuration prose, which describes colors, typography and layout, stays in the file as documentation. The functions are what the skill calls "the enforcement mechanism."